Markdown and HTML are the two formats from which Claude can create knowledge-base pages on an organisation's Oneteam Employee Experience Platform. Claude is also able to browse all document folders, which are presented as one flat, path-labelled list. Both abilities make up the documents area of the Oneteam connector in the Claude marketplace, where `create_document_page` and `list_document_folders` appear among the tools.